Creating, describing, listing or deleting Neon projects, and creating, describing or deleting branches, correspond to named tools that Claude can use: `create_project`, `describe_project`, `list_projects`, `delete_project`, `create_branch`, `describe_branch` and `delete_branch`. Three more, `list_branch_computes`, `list_organizations` and `get_connection_string`, are named for branch computes, organizations and connection strings. These ten tools belong to the Neon connector in the Claude marketplace.